Getting agent sessions reviewed for risks in self-hosted Claude Managed Agents takes three steps in the server's console, with the `admin` role. First, select **Risk detection** and click **Turn on risk detection**. Second, clear the checkbox of each agent that should be left out. The last step, which enables risk detection and launches its first check, is to click **Turn on for all agents**.